On-demand runners that sit behind a self-hosted Agent Proxy need the proxy's address, and passing it along is the job of the `spawn-runner` hook. In Claude Code self-hosted environments, which Team and Enterprise plans can use in public beta, the hook finds the address in `SELF_HOSTED_RUNNER_AGENT_PROXY_URL` and has to set that variable on every runner it launches. A new deployment should have its runner egress rule applied before any runner boots. The address reaches the hook from the orchestrator, the process that invokes it, which is started with `--agent-proxy-url https://<proxy-host>:8443`.